A developer building a recipe app asks Claude to turn pasted blog posts into JSON. The recipe object lists `title` and `servings`, and she hopes Claude will also add a `cuisine` field whenever a post mentions one. That field never shows up.

Structured outputs, the Claude API feature that makes Claude's response follow a JSON schema, requires `additionalProperties` to be `false` on objects. As a result, the keys she lists are the only keys Claude can return. Each key she wants has to be named, either under `properties` in a raw schema or as a field of the class or schema handed to the SDK. She adds the missing key:

```json
{
  "type": "object",
  "properties": {
    "title": { "type": "string" },
    "servings": { "type": "integer" },
    "cuisine": { "type": ["string", "null"] }
  },
  "required": ["title", "servings", "cuisine"],
  "additionalProperties": false
}
```